**`defaultModelEffort` in Claude Desktop on third-party (3P)**

`defaultModelEffort` is a configuration key that sets the effort level (the amount of thinking Claude puts into each response) at which the default model starts, replacing the level that Anthropic recommends. It affects only the default model, and every other model keeps its recommended level. Two cases lead to an adjustment: the level is one that the default model doesn't offer, or it is above the model's `maxEffort` cap. In both, the default model starts at the nearest lower level that it offers.